**Keeping an inline marketplace that Claude Code refuses**

To rescue a settings-declared marketplace whose name impersonates an official Anthropic one, rename it, remove the old name, restart Claude Code and reinstall its plugins. Removal uses `claude plugin marketplace remove <old-name>` or the `/plugin` **Marketplaces** tab, and it uninstalls the plugins and deletes their data, options and secrets where it can. Restart in the project's folder if a project settings file holds the entry. The rename comes first: one plain-ASCII, unofficial-looking name for both the entry's key and `source.name`, in each file (administrators handle managed settings), under `extraKnownMarketplaces`.